**Troubleshooting: a Claude API batch is rejected over `fallbacks`**

*Symptom.* Submitting a batch fails with a 400 `invalid_request_error` whose message follows this pattern:

```text
requests[{index}] (custom_id='{custom_id}'): The `fallbacks` parameter is not supported for batch requests.
```

*Background.* The `fallbacks` parameter belongs to server-side fallback, a beta feature (header `server-side-fallback-2026-07-01`) that makes the Claude API try a refused request again on a different model and return one response. Batch requests can't use it.

*Cause.* At least one request in the batch sets `fallbacks`. The rejection covers the whole batch, including every request that was otherwise fine.

*Finding the request.* The message points to the offender in two ways: its position in the `requests` list and its `custom_id`. For example, a request at index 12 with the ID `ticket-204` would produce:

```text
requests[12] (custom_id='ticket-204'): The `fallbacks` parameter is not supported for batch requests.
```

*Fix.*

1. Look up the request by the index or `custom_id` in the message and delete its `fallbacks` field.
2. Check the remaining requests too. Since one occurrence is enough to reject everything, the field has to be gone from all of them.
3. Submit the batch again.
4. For any batch requests that come back refused, follow the procedure for retrying refused batch requests.

If one function builds request bodies for both your live calls and your batches, make it omit `fallbacks` when the destination is a batch.